**Q: We have an old device profile that contains nothing but `organizationPluginsUrl`. It still locks local settings and overrides the Admin Console, as far as I know. Is leaving it harmless?**

**A:** Its effect has changed, and sessions can be lost. In third-party (3P) deployments, Claude Desktop v4.16336.0 (2026-11-03) changed a setting left past its deprecation date, such as `organizationPluginsUrl`, to be ignored instead of being an error. A device profile that holds only such settings no longer locks local settings, and it no longer sets aside the Admin Console's configuration. The Admin Console's retention periods then apply and delete idle sessions for good, so review those periods for the devices that carry this profile.